**What a server may expect after `InputRequiredResult`**

`InputRequiredResult` asks an MCP client for more input but does not guarantee a follow-up. Under Multi Round-Trip Requests in the 2026-07-28 specification, a server MUST NOT assume that the client will fulfill the `inputRequests` or retry the original request. When retries do arrive, the server MAY return an `InputRequiredResult` on multiple attempts at the same request, prompting the user repeatedly until it has what it needs to complete the work.